**Moving a conversation away from Claude Opus 5.6 and back**

A conversation that leaves Claude Opus 5.6 for another model doesn't bring that reasoning along: the Claude API removes it from the request to the other model. If the application continues to send the complete history, Claude Opus 5.6 is able to read its earlier reasoning on return. Claude Opus 5.5 differs, since several other models can use what it produced. The units that are carried over or dropped are thinking blocks.